A relocation consultant is writing a short guide for colleagues about using Claude to look for client housing in Spain and Portugal. He wants to record exactly which functions become available once the property service is connected.

The idealista listing in the Claude marketplace has a section headed "Tools" that names four of them:

```
get_howto
guide_idealista_assistant
property_detail
search_properties
```

These four tools make up the list for the idealista integration, which connects idealista with Claude for finding properties to buy or rent. His guide can copy the identifiers as written, in lowercase with underscores. For everyday use, the listing tells people to ask Claude by voice or text, with requests such as "find a motorcycle garage in Lisbon", and to refine a search by stating their specific requirements.